**`thread_already_continued` in Message Threads (beta)**

`thread_already_continued` is a 400 `error_code` on the Claude Messages API's message threads beta (header `message-threads-2026-08-12`), which stores a conversation server-side. A thread is append-only, and each response `id` can be continued once. Fix the error by continuing from the latest response `id`:

```json
"thread": {"type": "continue", "previous_message_id": "<previous response id>"}
```

If your application never received that latest response, replay the full conversation in a new create request instead.